Ms. Okafor teaches a science class in which reading ability varies widely. For each lesson she takes the same two pages of the textbook, retypes them in simpler and simpler versions, and then builds slides for the whole group. One spread costs her an evening.

An example task in Claude Cowork addresses this directly: adapting a standard textbook page to every reading level. Claude Opus 5.5 reads a single page of material in detail and returns a finished file for each audience that needs it. In the example, one textbook spread becomes a slide deck and reading handouts at three levels. Ms. Okafor would give Claude the spread, brief it on the audiences she teaches, and step away. She then reviews the deck and the handouts before class.